Two workspace actions on Claude Platform on AWS carry a result you can't reverse. Enabling the Enterprise Frontier Safeguards (EFS) beta is one, and attaching a customer-managed key is the other. Either starts, for that single workspace, a record of access by Anthropic personnel to covered data. The feature is Access Transparency, and it stays on for good. An organization carrying the traffic of customers to whom you offer EFS has its own rules.